`sc-brand-portfolio-strategy` is a skill in Search Console Skills, the Claude marketplace plugin by Automations.app. According to the listing, it assesses three cohorts, or groups, of search queries: brand, non-brand and ambiguous. The assessment is used to choose an organic-search growth strategy. The description also sets two limits on the skill: it does this work without claiming hidden queries and without claiming incremental lift.